Exact parameters and response fields matter to anyone working with usage and cost reports while profiling a Claude API project's tokens. The token-profile step of the `/claude-api cost-optimize` workflow takes its facts about those reports from one published Anthropic reference, separate from the guide and cookbook that supply measured savings. That reference is the Usage and Cost Analytics API documentation, and complete schemas are on the API reference pages it links to.